**Funder Fit: The Problem Kindora Was Built to Solve**

A small nonprofit that wants grant money must first decide which funders to approach. Inside a funder, program officers work to specific priorities, so broad outreach rarely leads anywhere, as Anthropic's case study of Kindora notes. Justin Steele, who co-founded Kindora, knows that side of the table. He spent a decade at a major tech company leading one of its largest philanthropy teams and oversaw nearly $700M in total giving across the Americas. In his words, program officers only "want to talk to you if you're in my area of interest."

Steele became a grant seeker himself in 2024, when he co-founded Outdoorithm Collective, a nonprofit that connects urban families with nature experiences. It had $30,000 in the bank and hundreds of families waiting for trips. The prospecting tools he found, meaning software that suggests likely funders, were either prohibitively expensive or unhelpful. One platform cost him $4,000 and returned 3,000 matches with no meaningful filtering. "Structuring unstructured information is AI's superpower," he said.

His response was a Python prototype, with Claude Sonnet writing the code. It eliminated 90% of 3,000 funder matches as poor fits and narrowed the list to about 75 worth pursuing. Steele and his wife Sally, the nonprofit's co-founder, applied to every one. They landed eight grants totaling $100,000 in the first year, most through cold outreach.

Kindora turns that approach into a product. It uses Claude to evaluate funder fit the way a program officer would, filtering thousands of matches down to the few worth pursuing. Its intended users are small and mid-sized nonprofits that cannot afford enterprise prospecting tools or the staff to run them.